# Design note: where the model calls are in a compiled-rules moderation pipeline

This note covers the cost structure of the Python pipeline from the Claude Cookbook guide "Content policy enforcement with Claude" (August 13, 2026). The pipeline has three stages, and they run at very different frequencies.

| Stage | What happens | Calls Claude? | How often |
|---|---|---|---|
| Compilation | Policy prose becomes deterministic JSON rules | Yes | Once per policy change |
| Extraction | Content, including images, becomes typed fields | Yes | One call per piece of content |
| Evaluation | A rule engine applies rules to fields and context | Never | As often as needed |

**Consequence for volume.** Only extraction grows with the amount of content. A team running the pipeline at scale has exactly one prompt to optimize.

**Decisions for that prompt.** The extraction schema goes into a cached prompt prefix. Backfills, meaning bulk extraction over content that already exists, go through the Batch API.

**Consequence for policy work.** Because evaluation involves no model, checking stored extractions against a new ruleset version costs nothing. The same holds for a what-if question, such as how an ad would fare in another state or channel.

**Exception.** Free re-evaluation covers only fields that were already extracted. Some rules depend on a derived field, which is a judgment that Claude makes about the content by following a `judge` instruction. If a new rule introduces a derived field that the earlier extraction lacked, the content has to be extracted again before the rule can be evaluated. In the guide, a new rule about sign-up bonuses added `signup_bonus_over_1000`, and the ad creative was re-extracted with the new ruleset's derived fields before evaluation.